A developer who needs the exact fields, rules, or limits for refused Claude API requests is dealing with three related subjects. The first is the refusal itself. The second is fallback, where another model takes over a refused request. The third is fallback credit, which is redeemed on a retry. Claude Platform gathers the lookup material for all three under one title: Refusals and fallback reference.